A new analyst joins a logistics company the same week a contractor leaves. The operations lead who runs the company's Files.com site has to add one account, remove another and adjust who belongs where and who can reach what. She wonders whether the Claude integration touches account administration or only documents.

The Files.com MCP connector, which brings a Files.com site into Claude, lists administrative tools on its Claude marketplace page. For users there are Create_User, Find_User and Delete_User. For groups there are Create_Group, Find_Group and Delete_Group. For permissions there are Create_Permission and Delete_Permission. Adding the analyst maps to Create_User, and removing the contractor maps to Find_User and Delete_User. The connector uses the existing Files.com permissions and access controls of whichever account she connects.